**Q: When I switch back to my terminal, the Remote Control confirmation in Claude Code ignores me for a moment. Bug?**

That pause is deliberate. Claude Code 2.1.281 improved the Remote Control confirmation so that its options are briefly inactive again after the terminal window regains focus. The purpose is to keep a key pressed while switching back from answering the confirmation. Remote Control received a second change in the same release, this one for attachments: downloads began to reuse connections and to skip files that had already been downloaded in the session.